No one can answer a confirmation prompt in a shell that has no terminal, so in that setting `ant apply` stops after displaying its plan for the Claude Managed Agents files and creates nothing. A coding agent that meets this behavior is not entitled to approve the change by itself. It runs `ant apply --dry-run -v` on the files, presents the result, and waits for the user to agree. The user's agreement is then expressed by rerunning the command with `--yes`.